**`claude plugin validate`**

`claude plugin validate` is the authoritative check for a Claude Code plugin manifest (`plugin.json`). You run it from your shell and give it the plugin directory:

```bash
claude plugin validate ./my-plugin
```

It reports one of three results. `Validation passed` means the manifest loads. `Validation passed with warnings` means it loads but the validator found something to fix. `Validation failed` means the manifest has a problem that Claude Code also reports when it loads the plugin.